`org:admin` is the OAuth scope that an access token must carry to call the Claude API's Service Account Workspace Member endpoints, which are part of the beta organization API. A token with this scope comes from one of two places. The first is a login command that requests the scope:

```
ant auth login --scope org:admin
```

The second is a workload identity federation (WIF) rule. An Admin API key is not a substitute for either, because these endpoints do not accept Admin API keys.